`confirm` is the approval callback of the beta computer toolset (`computer_toolset_20260801`) in the Anthropic TypeScript SDK. The toolset consults it ahead of every call, and the call goes ahead only when the answer is exactly `true`. Every other answer counts as a refusal, as does an exception thrown from the callback. If you want to choose the wording of the refusal, throw a `ToolError`, which is exported from `@anthropic-ai/sdk/helpers/beta/toolsets`. `MyDesktop` below is your `BetaAbstractComputerToolset20260801` subclass and `backend` reaches the desktop.

```ts
const desktop = new MyDesktop(backend, { confirm });
```